Contextual retrieval, where Claude adds situating context to each document chunk in a RAG (retrieval-augmented generation) pipeline, does not pay off equally for all material. With simple documents you might not see dramatic improvements. According to Claude Academy's "Claude with Amazon Bedrock" course, its value increases as documents become more complex, particularly when they have intricate cross-references and dependencies between sections.